**The text editor tool was declared in my first call to Claude. To keep things tidy I planned to leave `tools` off the later calls in the same conversation. Fine?**

Keep it on. Anthropic's multi-turn example for the text editor tool repeats the definition in every `client.messages.create` request: the opening prompt, the follow-up that returns the file contents after `view`, and the follow-up that confirms the `str_replace` edit. With the Python SDK, each of those calls has the same shape, and only `messages` grows:

```python
client = anthropic.Anthropic()

response = client.messages.create(
    model="claude-opus-5-6",
    max_tokens=1024,
    tools=[{"type": "text_editor_20250728", "name": "str_replace_based_edit_tool"}],
    messages=messages,  # the conversation so far, ending in a tool_result
)
```

The definition is short, just a `type` and a `name`, so a shared constant handles the repetition.